A holding company runs several subsidiaries as linked Claude Enterprise organizations under one parent. Its central analyst wants to see who at the shipping subsidiary asked for a connector, and assumes she must request a separate key from that subsidiary.

She may not need one. List Connector Request Requesters, in the beta Connectors API, has an `organization_id` query parameter. A `read:compliance_org_data` or `read:org_audit` key created for all of a parent's linked organizations can use it to read a child organization instead of the one where the key was created. The value is the child's UUID or its `org_`-prefixed ID.

A value in neither form returns 400. An organization that is not a child of the key's parent, or where the Connectors API is unavailable (for example, one with HIPAA readiness enabled), returns 404. Calls need `anthropic-beta: ce-connectors-2026-09-16`, and `read:compliance_org_data` works only while the Compliance API is enabled.